**Does the breakpoint that the Claude API adds after server tool results inherit the TTL from my own cache markers?**

It doesn't. When prompt caching is enabled and Claude uses a server tool (web search, web fetch or code execution, for example), the API adds a cache breakpoint on the tool result, and that breakpoint always uses the default 5-minute TTL, the time the cached entry lives. Whatever TTL you set on your own `cache_control` markers has no influence on it.

You'll find these writes in the response `usage` under `cache_creation.ephemeral_5m_input_tokens`. A nonzero value there is possible even if all of your markers use a 1-hour TTL. The automatic breakpoint appears only when the request contains at least one `cache_control` marker of your own.